Adding up the rows, or using the detail call, is the prescribed way to get a dependable total out of QuickBooks when building a cash flow forecast, because the totals in QuickBooks summary objects can be wrong. Claude is also told to consult `../../shared/quickbooks-report-traps.md` ahead of quoting any such summary total. Both instructions appear in cash-flow-snapshot, the skill in Anthropic's Small Business plugin that produces 30/60/90-day forecasts.